**Which computer settings survive an organization sign-in in Claude Code**

Four things configured on a computer can carry through when a Claude Code user signs in to certain organizations. Managed allow rules and the default mode are retained. The status line and the list of MCP servers are retained too, unless the console supplies its own. Claude Code 2.1.337 introduced this on December 4, 2026 for sign-in to an organization in Anthropic's Enterprise Admin Console.